**Head and history: two ways to read a Managed Agents memory**

Claude Managed Agents offers memory stores (public beta, header `agent-memory-2026-07-22`, which the SDK sets automatically): workspace-scoped collections of small text files that persist from one session to the next. Each file is a *memory*, and it can be read in two ways that answer different questions.

The first way asks what the memory says now. `memories.retrieve` answers that, and it always returns the current head, however many times the file has changed.

The second way asks what the memory said before. Creating, updating or deleting a memory each writes an immutable snapshot called a *memory version*, with an ID of the form `memver_...`. Versions keep accumulating throughout the life of the parent memory, and together they form the record used for auditing and rollback. They are reached only through the version endpoints, which the Python SDK exposes as `client.beta.memory_stores.memory_versions`.

Reading history usually takes two calls. The first finds the version, and the second fetches its text:

```python
for v in client.beta.memory_stores.memory_versions.list(store.id, memory_id=mem.id):
    print(f"{v.id}: {v.operation}")

version = client.beta.memory_stores.memory_versions.retrieve(
    version_id, memory_store_id=store.id
)
print(version.content)
```

Here `version_id` is one of the IDs printed by the loop. The listing is paginated and starts with the most recent version, so older states appear further down. By default it carries metadata alone, which explains why the loop prints IDs and operations but no text. A caller who wants the text of every version in the listing itself passes `view="full"` to `list`, and `content` is then included on each item.